Design-space-explore, a skill in Anthropic's Claude for Manufacturing plugin, supports one CAD tool on one platform: Autodesk Fusion on the desktop, with no cloud path and no fallback CAD backend. According to the skill, no connector currently reaches SolidWorks, Creo, NX or Inventor, which leaves customers on those tools with no path to it at all. It still keeps a CAD-adapter layer, so that a CAD connector appearing later can drop in without a redesign.